**Q: Honestly I'd like to help, but I'm a bit nervous. If I share my Claude voice recordings, could Anthropic clone my voice or build a voiceprint of me? What are they actually for?**

Anthropic doesn't use your recordings to recreate your voice, and it doesn't use them to recognize who you are from your voice.

Their purpose is to evaluate and improve Claude's voice mode and dictation. One example is checking how accurately Claude understands what you say. Sharing is optional and stays off until you turn it on. It's currently offered in Claude for iOS and Android on Free, Pro, Max, and Ultra plans.